The Create session dialog box in the Claude Console can add MCP servers only to a new agent, which shapes how you attach a server reached through an MCP tunnel (Claude Platform, research preview). Open the Sessions page at `platform.claude.com/sessions`, switch the sidebar's workspace picker to the workspace holding the tunnel, and click **Create session**. In the **Agent** dropdown menu, choose **Create new agent**, then fill in the **Name** field for the Claude Managed Agents agent.